# Troubleshooting Claude Tag around launch

These entries cover Claude Tag, Claude in Slack on Team and Enterprise plans.

**`Launch Claude Tag` can't be pressed.** When the Launch step of setup lists public channels, the button stays unavailable until you select at least one of them.

**Claude Tag says nothing in channels.** Check whether the usage balance is funded. Claude Tag runs on usage credits, and both its channel messages and its tool actions draw from the organization's balance. If you skipped the Buy usage credits step, fund the balance from the Usage page. If you are still on that setup step, enter $5 or more, confirm the total, and press `Buy now` to charge your saved card.

**Claude Tag won't use a colleague's connector for my request.** This is intended. A connector is a tool on one person's claude.ai account. In a channel or group direct message (DM), Claude Tag can offer to use it only for a task its owner asked for, after the owner allows it. A channel's connections (Claude Tag's own sign-ins) likewise don't follow you into a DM.

**A member is now asked to connect a Claude account in a DM.** Under the default `Anyone in your connected Slack workspaces` option, people with no connected account, Slack guests excepted, get one-to-one DMs on the organization's bill for a limited time only. Once they connect an account, those DMs run on it. Group DMs need no account, and the per-person limits don't apply to them.

**Another company's people still get answers after access was restricted.** On a Team plan this can sometimes happen in a Slack Connect channel even with `Only members of your organization` selected. Set `How should Claude work in channels with guests` to `Restrict`.